The Claude Cookbook's evaluator-optimizer implementation (December 2024) consists of three Python functions: `generate`, `evaluate` and `loop`. `generate` produces a solution, `evaluate` judges it, and `loop` alternates between them until the requirements are met. Two helpers from the recipe's `util` module support them. `llm_call` sends a prompt to the model, and `extract_xml` pulls the content of a named XML tag out of the response.

```python
from util import extract_xml, llm_call

response = llm_call(full_prompt)
thoughts = extract_xml(response, "thoughts")
```